# Questions about building a long-running conversation loop with the Anthropic SDK for Rust

**Can the SDK try another model when one refuses?**
Yes, on beta message calls. Version 0.4.0 (2026-12-21) added a middleware, `anthropic::beta::BetaRefusalFallbackMiddleware`, for `client.beta().messages()`. A refused request goes on to the next model of the list you provide, whether or not the call is streamed.

**How do I see that the model changed?**
The message includes a `fallback` block for each change of model. The API's own `fallbacks` param marks changes the same way.

**How does the conversation stay with the model that accepted?**
Pass a `BetaFallbackState` with `Call::extension`.

**What about turns that stop early?**
Version 0.5.0 (2026-12-22) added two client features that resume such a turn, `beta_max_resumes` and `beta_resume_if`. For streaming, that release made the beta accumulator build `incomplete_content`.

**What will the loop's logs show when a request fails?**
From version 0.2.0 (2026-12-16), the text of an API error includes the error type and its details. The same release gave `ConfigError` a `downcast_ref` method.

**My loop uses MCP (Model Context Protocol) servers and media URLs. Are there error codes to watch for?**
Version 0.2.0 added two that are relevant, `organization_mcp_servers_disabled` and `organization_media_urls_disabled`.